Tomás, a game developer, has installed the plugin that links his studio's chat app with his coding assistant. Now he wants to handle the access side: pairing things up, keeping a list of who is permitted, and setting the rules. He does not know where those controls live.

The plugin he installed is Discord, a messaging bridge for Claude Code listed in the Claude plugin marketplace, and it has access control built in. One command manages that access control:

```
/discord:access
```

Three things are managed through this command: pairing, allowlists, and policy. An allowlist is a list of permitted entries. Because the Discord plugin groups all three under `/discord:access`, Tomás uses the same command whether he is dealing with pairing, changing an allowlist, or adjusting the policy.